The manual loop and the tool runner are the two ways to execute tools with the Anthropic Java SDK. In the manual loop, application code looks at each tool call that Claude makes, invokes the matching tool and sends the results in a follow-up request, which gives it custom control over execution. The tool runner is an SDK feature that runs the tools and sends their results on the application's behalf. It suits cases where that custom control isn't needed.